In Anthropic's anthropics/financial-services repository, clean-data-xls is a spreadsheet-cleaning skill intended for data that is messy, inconsistent or in need of prep before analysis. Its description lists the phrases that trigger it: "clean this data", "clean up this sheet", "normalize this data", "fix formatting", "dedupe", "standardize this column" and "this data is messy".